A consultant on the road works in Excel through her browser. Claude's large writes to a client model sometimes fail, and a second, 130 MB workbook is waiting to be opened.

Two browser limits affect Claude for M365 here. One request in Excel on the web is limited to 5 MB, so large reads and writes can fail on the web. Separately, a workbook opened in a browser can be up to 100 MB, depending on the subscription.

For the failing writes, she can split the change into smaller requests and name the sheet and range that each one covers. The 130 MB file is above the browser size limit, so she should open it in Excel on the desktop.